Never having seen a certain refusal label from a model is no reason to leave it unhandled in Claude API code. Safeguards are specific to each model, so coverage varies. Claude Haiku 5.5 and Claude Sonnet 5.5 lack only `cryptanalysis` out of six named values, Claude Sonnet 5.6 and Claude Fable 5.2 have the full six, and Claude Opus 5 has a smaller set than Claude Opus 5.5. An application should be prepared for all of these labels, which Claude Platform calls refusal categories.